A chatbot that opens every request with the same long instructions can have that shared beginning reused from a recent request, which brings down cost and processing time. By default the stored prefix lasts 5 minutes, and each request that uses it renews the lifetime without any additional charge. On Claude Platform the mechanism is prompt caching, running at its default 5-minute duration.